**Q: How do I tell Claude which of my functions it can call? Python SDK, Claude API.**

Pass a `tools` array to `client.messages.create`. That array tells Claude what's available. Each entry has a `name`, a `description` and an `input_schema`, which is a JSON schema for the tool's inputs. This example defines a weather tool with one required string input:

```python
tools = [
    {
        "name": "get_weather",
        "description": "Get the current weather for a city.",
        "input_schema": {
            "type": "object",
            "properties": {
                "city": {
                    "type": "string",
                    "description": "The city to get weather for",
                }
            },
            "required": ["city"],
        },
    }
]
```

Include it in the call as `tools=tools`. Claude can then request `get_weather`, and your own code runs the function and returns the result.